**Branching on `tool_name` in the tool search loop**

The `tool_name` check in the Python loop of the Claude Cookbook recipe "Tool search with embeddings" (November 24, 2025) decides how each tool call is answered. When the name is `tool_search`, the result's content is a list of `tool_reference` blocks naming the discovered tools. Any other name is executed by the application, and the content is a JSON string.

```python
if tool_name == "tool_search":
    tool_references = handle_tool_search(tool_input["query"], tool_input.get("top_k", 5))
    tool_results.append(
        {"type": "tool_result", "tool_use_id": tool_use_id, "content": tool_references}
    )
else:
    mock_result = mock_tool_execution(tool_name, tool_input)
    tool_results.append(
        {"type": "tool_result", "tool_use_id": tool_use_id, "content": mock_result}
    )
```